A team negotiating a contract often needs a file it can keep working in: one that shows precisely which words changed, lets a reviewer accept or reject suggestions, and can be passed to colleagues with its markup. Claude can produce such an editable document from a contract. The mechanism is a script, written by Claude, which places the tracked changes and the comments into the file programmatically.